**Clearing an API key from a terminal before using Claude Code**

Using Claude Code with a subscription requires that no API key be defined in the environment, so a key set in the terminal has to be dropped. Windows PowerShell deletes it with `Remove-Item`:

```
Remove-Item Env:ANTHROPIC_API_KEY
```

Windows CMD uses `set` with nothing after the equals sign:

```
set ANTHROPIC_API_KEY=
```

macOS and Linux use `unset`, which removes the key only temporarily:

```
unset ANTHROPIC_API_KEY
```

The target in every case is the variable `ANTHROPIC_API_KEY`.